Whether Access Transparency (the audit trail of Anthropic employees viewing covered content) starts for one workspace or an entire organization can depend on the product in use. A Claude Enterprise organization gets it organization-wide, without coverage of claude.ai content. Organizations on Claude Models on Google Cloud (Anthropic managed), Claude Platform on AWS, or Claude Platform get it in just the workspace involved. These scopes hold unless the organization carries traffic for customers to whom it offers Enterprise Frontier Safeguards, a case checked first. The trigger here is attaching a customer-managed encryption key (CMEK).